**`Installing a plugin from its details (Enter) in /plugin shows its full error.`**

This sentence ends Claude Code's `/plugin` install failure summary when a reason in the summary was shortened. Some reasons, such as git's output after a failed clone, show only their first line. To read the rest, run `/plugin` in your session, select the plugin on the **Discover** tab, and press **Enter** to install it from its details. Should the install fail there, the details view displays the whole error.